**Anthropic PHP SDK 0.7.0**

Version 0.7.0 of the Anthropic PHP SDK (`anthropic-sdk-php`) shipped on 2026-03-16. It introduced a tool runner in beta and added structured output helpers for messages. The same release moved the thinking display setting, named `thinking-display-setting`, to general availability (GA). It also cleaned up the SDK's model enum list.